**Guarding against double execution of a slow tool**

Imagine a custom tool that takes a while to run in your system, inside a Claude Managed Agents (beta) session with async tools. More than one idle event can name that same call, so a client that starts the tool for every mention may run it twice. Remembering the IDs of calls you have run, and skipping them when they reappear, keeps it to one execution per call. The events that can repeat a call are `session.status_idle` events.